**Q: I'm facilitating the Agent SDK workshop next week. What credentials do attendees need to collect beforehand? Salesforce, monitoring tools, anything like that?**

Just one. The anthropics/agent-sdk-workshop repo, the hands-on materials for the Python Claude Agent SDK, requires no external API keys beyond `ANTHROPIC_API_KEY`. Every tool is backed by static JSON in the repo, so the Claude API is the only network dependency.

After cloning and running `pip install`, attendees copy the example environment file, paste their key into `.env`, and start the demo:

```bash
cp .env.example .env
./workshop demo
```

Have them run `./workshop check` before the timed exercises. It catches a wrong Python version, a missing key, or a key pasted into `.env.example` instead of `.env`.